Four hex color codes, `#2b1e3e`, `#4a4e8f`, `#a490c2` and `#e6e6fa`, make up the palette of a presentation theme in Anthropic's anthropics/skills GitHub repository. In the same order, the colors are named Deep Purple, Cosmic Blue, Lavender and Silver. Together they form the palette of Midnight Galaxy, a theme belonging to the theme-factory skill.